The shell script that starts containers for an event-ticketing company's seating-chart agent has grown to hundreds of lines. The team would like to decide where each container runs in ordinary application code, next to the rest of its backend.

Claude Managed Agents self-hosted sandboxes (beta, header `managed-agents-2026-04-01`) offer an SDK poller for this. It takes the place of `ant beta:worker poll --on-work`, where the CLI claims work and calls a script. Three SDKs include it:

- Python: `work.poller()`
- TypeScript: `new WorkPoller()`
- Go: `environments.NewWorkPoller()`

The poller polls the environment's work queue and hands over each session that it claims. Starting the sandbox is left to the team's code, using any launcher. Since that code now sits between the claim and the worker, it also forwards each work item's `secret` (Go: `Secret`), the per-session credential, to that session's sandbox only.